So that each new artifact starts from a user's own choices rather than a blank slate, recurring work can be captured once and reused. The user supplies logos, decks, screenshots, typography specs or other reusable assets, whether as a GitHub repo, as design files, or as raw uploads, and Claude analyzes them. Later designs are built from the resulting components, and Claude compares its output with them and fixes it before showing anything. The result of that analysis is a design system in Anthropic's Claude Design, and several can be kept at once, as Nate Parrott explained in July 2026.